**My triage memo has bracketed labels after every citation, like `[model knowledge — verify]`. What do they mean, and can I clean them out?**

Those are source tags. The subpoena-triage skill in claude-for-legal tells Claude to label every rule reference, case, statute and regulation by origin:

- `[Westlaw]`, `[CourtListener]`, `[Trellis]`, `[Descrybe]` or the MCP tool name mark citations retrieved from a legal research connector.
- `[web search — verify]` marks web search results.
- `[model knowledge — verify]` marks citations recalled from training data.
- `[user provided]` marks citations you supplied.

According to the skill, citations tagged `verify` carry higher fabrication risk and should be checked first. Its instruction is never to strip or collapse the tags, because they are counsel's fastest signal of which citations to verify before asserting them in objections or filings.